"I'll do it later" does not get a new matter past the conflicts step in Anthropic's litigation-legal plugin, part of the claude-for-legal repository. If conflicts have not been run, no `matter.md`, no `history.md` and no `_log.yaml` entry is created until the user makes a recorded choice. The options are running the check immediately, marking it pending with an owner and a due date, or bypassing it with a documented rationale. The `/matter-intake` skill enforces this hard gate for the status `not-run`.